# Worked example: many questions about one book, batched and cached

A teacher wants several analyses of Pride and Prejudice from `claude-opus-5-6` and does not need them immediately. Two Claude Platform features fit. The Message Batches API processes the requests asynchronously at a discount, and prompt caching lets requests reuse content marked with `cache_control`. Batches support caching, which can cut cost and processing time, and the two pricing discounts can stack.

The Python SDK script builds one `system` list and generates a `Request` per question:

```python
import anthropic
from anthropic.types.message_create_params import MessageCreateParamsNonStreaming
from anthropic.types.messages.batch_create_params import Request

client = anthropic.Anthropic()

system = [
    {"type": "text", "text": "You are an AI assistant tasked with analyzing literary works.\n"},
    {
        "type": "text",
        "text": "<the entire contents of Pride and Prejudice>",
        "cache_control": {"type": "ephemeral"},
    },
]

questions = {
    "my-first-request": "Analyze the major themes in Pride and Prejudice.",
    "my-second-request": "Write a summary of Pride and Prejudice.",
}

message_batch = client.messages.batches.create(
    requests=[
        Request(
            custom_id=custom_id,
            params=MessageCreateParamsNonStreaming(
                model="claude-opus-5-6",
                max_tokens=1024,
                system=system,
                messages=[{"role": "user", "content": question}],
            ),
        )
        for custom_id, question in questions.items()
    ]
)
```

The `system` value is a list of two text blocks. The short one gives instructions, and the large one holds the novel and carries `"cache_control": {"type": "ephemeral"}`. Since all requests reference the same list, only the `custom_id` and the user message vary.

Timing matters when the teacher has more questions to send. A cache entry has a 5-minute lifetime, and a steady stream of requests prevents it from expiring, which makes hits more likely. Hits in a batch remain best-effort however the requests are arranged.